A Claude API stream that has begun and then delivers nothing for 5 minutes fails under the Anthropic PHP SDK's defaults. To allow a longer or shorter silence, pass a number of seconds, either when constructing the client or on an individual request. Below, one stream may stay silent for 600 seconds:

```php
$stream = $client->messages->createStream(
    maxTokens: 1024,
    messages: [['role' => 'user', 'content' => 'Hello, Claude']],
    model: Model::CLAUDE_OPUS_5_6,
    requestOptions: RequestOptions::with(streamIdleTimeout: 600),
);
```

The request option controlling this limit is `streamIdleTimeout`.